A grant-tracking assistant built on `claude-sonnet-5-5` keeps missing things: a funder's site opens guidelines in a new tab, a spreadsheet downloads, and Claude hears of neither. The developer's tab-reporting code returns only the page in front.

In the browser toolset of the Claude Python and TypeScript SDKs (beta), that report comes from the driver's `_browser_state` method (`browserState` in TypeScript). The SDK calls it after every call that returns a result, refused and failed calls included, so it has to work in those moments too. It should return all open tabs and list in `state_changes` whatever happened since the previous report:

- tabs that opened
- download events
- one `BetaNavigationRefused` per navigation that the driver's request hook blocked
- one `BetaDialogDismissed` per native dialog that the driver dismissed